**`DISABLE_UPDATES` in a Claude apps gateway deployment**

`DISABLE_UPDATES` is the variable that blocks the Claude Code CLI's updates when it's set to `1`. It matters in Claude apps gateway deployments because client update checks are separate from gateway traffic. Administrators who want developers on a specific Claude Code version pin that version through their own distribution, and they use this variable to block the CLI's updates.

```
DISABLE_UPDATES=1
```